**Q: What does `anthropic_beta_agent` give me for a custom tool?**

Four read-only attributes. The `anthropic_beta_agent` data source in Anthropic's Terraform provider (`anthropics/anthropic`, in public beta) reads a Claude Managed Agents agent, and its `tools` list describes a custom tool under `tools.custom`:

- `name` (String)
- `description` (String)
- `input_schema` (String), the JSON Schema for the tool's input parameters
- `permission_policy` (nested attributes), the permission policy for this tool

Three of the four are plain strings, and only `permission_policy` is a nested object. None of them can be set through the data source, because `tools.custom` only reports what the retrieved agent has.